Primary Owner is one of the four built-in roles on Claude Team and Enterprise plans, alongside User, Admin and Owner. An organization can have only one Primary Owner, so the role cannot be given to two accounts at once. The seat is not an extra on top of the plan: it uses one of the plan's licenses.